SEP-1046, a Model Context Protocol (MCP) proposal created on 2025-07-23, addressed the security implications of the OAuth client credentials flow by referring to the existing OAuth security guidance. The flow it proposed serves machine-to-machine scenarios without an interactive end user, using either RFC 7523 JWT Assertions or client secrets via HTTP Basic authentication. SEP-1046 has reached Final status and is a historical record, so the current MCP specification and its changelog are the authority on present requirements.